**Why check the origin line at all? Isn't the signature the part that matters?**

They answer separate questions. In the Access Transparency transparency log (beta, Compliance API), a valid signature by a key that appears in Anthropic's published key fingerprints proves that the checkpoint came from Anthropic's transparency log service. It does not say whose log the checkpoint describes. The origin line inside the signed checkpoint is what ties it to your organization. Derive the expected value yourself as `axt.anthropic.com/<organization UUID>`, using the UUID from the Claude Console rather than an API response, and compare it with that line in addition to verifying the signature.